**Our engineers are each getting pretty good with frontier models, but everyone has their own tricks. Does Block's AI lead have advice for teams like ours?**

He does. Asked by Anthropic in October 2026 for advice to other engineering teams working with frontier models, Bradley Axen, Head of AI Capabilities at Block, said Block has thousands of people working with AI. They learn what works as individuals, and they improve the systems around them. His point was that organizational maturity arrives when all of that context and organizational knowledge is remembered at a system level instead of staying with individual people.